**Q: I'm on Windows and figured Claude Code ran every Bash command through Git Bash. Apparently read-only ones run inside Claude Code? Can I force them into Git Bash?**

Yes. The environment variable `CLAUDE_CODE_DISABLE_IN_PROCESS_SHELL_READS`, set to `1`, makes read-only Bash commands on Windows run in Git Bash rather than inside Claude Code. It requires Claude Code v2.1.333 or later. In PowerShell, set it before launching:

```powershell
$env:CLAUDE_CODE_DISABLE_IN_PROCESS_SHELL_READS = "1"
claude
```

The equivalent in CMD is:

```batch
set CLAUDE_CODE_DISABLE_IN_PROCESS_SHELL_READS=1
claude
```

Both forms last only for that terminal session.